**Q: Our agent adds and removes tools mid-conversation. Must we replay all of that after every compaction, or can the summary remember it?**

It can, under one condition. When a Claude API on-demand compaction request (beta `compact-2026-09-04`) also carries the `inline-tools-2026-09-15` beta header, the returned `compaction` block records the summarized messages' net tool changes in a `tool_changes` field.

Send that block back unmodified, with the `inline-tools-2026-09-15` header on every request that includes it. The tool changes then carry over by themselves, so re-declare none of them.

Check for the field before deciding. A block without `tool_changes` carries no tool changes, and you must re-declare them in a `role: "system"` message directly after the adopting request's new `user` turn.